A Ruby project that uses deployments or environment variable credentials with Claude Managed Agents relies on support that Anthropic's Ruby SDK gained on 2026-06-09 in version 1.48.0. Projects that only need vault validation, webhooks, outcomes or multiagents were served earlier, since those four Managed Agents features shipped on 2026-05-06 in Anthropic Ruby SDK version 1.39.0.